**My system calls this customer `user_12345`. Can I put that in the URL when I get their user profile from the Claude API?**

The URL takes the profile's own ID, which is a different value. The Claude API's Get User Profile endpoint, `GET /v1/user_profiles/{user_profile_id}`, has one path parameter, `user_profile_id`. It is a string holding the ID of the user profile to get, and user profile IDs have the form `uprof_...`.

The endpoint's example response shows both kinds of value side by side. The profile's `id` is `"uprof_011CZkZCu8hGbp5mYRQgUmz9"`, while `"user_12345"` appears as `reference_id` inside `external_user_details`. The value that begins with `uprof_` is the one that belongs in the path.